# Worked example: tracing one request through Claude Platform on AWS

Follow a single Messages API call from an application running in an AWS virtual private cloud (VPC). Each step shows which company is responsible.

**1. The request leaves the VPC.** AWS PrivateLink is supported for connecting a VPC to the Claude Platform on AWS endpoint, so the application can use that route.

**2. The caller is authenticated.** AWS supplies this layer. The request is either signed with SigV4 (AWS's request-signing scheme) or carries an API key, and access control is based on AWS IAM.

**3. The model runs.** Anthropic operates Claude Platform on AWS, and Claude models run on Anthropic-managed infrastructure. On Amazon Bedrock this step differs, because AWS operates the inference stack there. The call could equally have used Agent Skills, code execution or a beta feature, since the offering brings the full Anthropic platform experience to an AWS account.

**4. Limits are applied.** Anthropic manages rate limits and quotas. AWS manages them for Claude in Amazon Bedrock.

**5. The data is processed.** Anthropic is the data processor for the inference input and output, and Anthropic's data use terms apply to the customer. AWS processes billing and identity metadata under the marketplace model. On Bedrock, the inference data processor is AWS.

**6. Usage is billed.** Charges go through AWS Marketplace, whereas Bedrock usage is billed as a native AWS service.

**7. The team opens a console.** It uses the Claude Console at `platform.claude.com`, reached through the AWS Console. Bedrock customers use the Bedrock Console.

AWS appears in the access and billing steps because the arrangement is a commercial integration for billing and access, while the model itself is run by Anthropic.